**Q: What paperwork should I have ready before the ip-legal onboarding interview, and how do I hand it over?**

The cold-start-interview skill of the ip-legal plugin, part of Anthropic's anthropics/claude-for-legal repository, tells Claude to ask for five kinds of practice documents:

- a portfolio list, or an export from your IP management system
- brand guidelines
- cease-and-desist (C&D) templates
- your enforcement playbook
- your open source (OSS) policy

You can point to them in any of three ways. The skill accepts file paths, Google Drive links, or record IDs from an IP management system.